**Q: Creating an agent with `ant` printed JSON, but listing agents took over my whole terminal. Is my install broken?**

Your install is fine. The `ant` CLI for the Claude API picks its default output by the kind of command:

- Commands that create or modify a resource use `auto`, which prints indented JSON.
- List and retrieve commands open the interactive explorer, a browsable view of the response, when they write to a terminal.
- Those same list and retrieve commands print indented JSON when their output is piped.

To get one predictable result wherever the command runs, pass `--format`, which replaces either default:

```bash
ant beta:agents list --format json
```

If you're already inside the explorer, press `q` to exit.